A sell-side analyst is short on time and asks whether the company background piece matters once the modeling starts. In the initiating-coverage skill from Anthropic's financial-services repository, the document from Task 1 (Company Research) has four uses.

It works as a standalone company analysis. It feeds Task 2 (Financial Modeling) by supplying business context for projections. It feeds Task 4 (Chart Generation) by supplying data for company and competitive charts. It is also the foundation for Task 5 (Report Assembly), where its Company 101 sections are copied verbatim.

The last use has a practical effect: wording in those sections reaches the assembled report unchanged, so a mistake left in the Task 1 document would carry over. Task 1 itself has no prerequisites and needs only a company name or ticker symbol.